A shift supervisor knows that 120 suspect parts reached a customer, but nobody has been assigned to chase them yet. She wonders what the record must hold and whether she should put a name on it.

Under the nonconformance report (NCR) contract of the claude-for-manufacturing plugin, every containment entry (one place where suspect parts sit) requires `location`, `qty`, `uom`, `checked`, `action`, `urgency` and `source_ref`. Urgency is `immediate`, `same_day` or `routine`. The `owner` field is required but holds a null value, left blank for assignment. For customer locations, `customer` is required too, with one entry per customer. The contract's worked example has this entry:

```yaml
- { location: at_customer, qty: 120, uom: each, checked: true, action: "Notify Example Aerospace; request quarantine of PO-4471 receipt.", urgency: immediate, owner: null, customer: "Example Aerospace", source_ref: "netsuite:shipment/SH-30211" }
```

She leaves `owner` null, and a second customer would get its own entry.